**Header or body: where do I specify the payer on a Linked billing request?**

The body. In Linked billing, a beta Claude Platform OAuth feature, a request that your app's operator service account sends for a linked customer has two relevant parts. The `anthropic-user-profile-id` header names the customer's user profile, the record in your organization that stands for them. The body's `billing_policy` field then settles the payer through `bill_to`:

- `bill_to` set to `user_profile`: the customer pays.
- `bill_to` set to `self`: you pay.
- No `billing_policy` in the body: you pay.

Any request that includes `billing_policy` also needs the beta header `user-profiles-billing-2026-10-01`. A request sent with the customer's own access token works differently and bills only that customer.